**Refusing an action that Claude in Chrome proposes**

If Claude in Chrome, a paid-plan feature, asks permission for something on a website and you don't want it done, you can stop that action from happening. From there, two paths remain open to you: skipping the task or attempting it another way. The option that refuses the request sits alongside "Allow this action" and "Always allow actions on this site," and it is called "Decline."